**Explaining where a client's returns came from**

The top 3 contributors and top 3 detractors help explain why a portfolio returned what it did. Alongside them, a client review should identify the asset classes or positions that drove returns and note any outsized effect from one position. In Anthropic's anthropics/financial-services GitHub repository, these items make up the performance attribution that the meeting-prep-agent plugin's `client-review` skill asks Claude to prepare.